Tomás enables a Claude Code plugin from his shell, sees a success line, and then spots a warning right below it:

```text
⚠ /home/user/.claude/settings.json does not load (its "permissions" is not valid), so Claude Code ignores the whole file, including anything this command wrote there.
```

He can't tell whether the command succeeded. It did. The trouble lies in the settings file the warning names: it contains an error, and until that error is fixed Claude Code disregards the entire file, including whatever the command just wrote into it.

This warning, `does not load (...), so Claude Code ignores the whole file`, follows the success line of four shell commands: `claude plugin install`, `claude plugin enable`, `claude plugin disable` and `claude plugin marketplace add`. The text in parentheses tells Tomás which error to fix.